While reviewing a teammate's pull request, Aiko spots a shortcut. The code sorts the roles of their Anthropic organization into two piles: roles that Anthropic supplied, and everything else, which it labels as the organization's own.

The second pile rests on an unsafe assumption. The `anthropic_beta_rbac_role` data source in the Anthropic Terraform provider, currently in public beta, reads one RBAC (role-based access control) Role. Its read-only `source` attribute says whether that role is built-in or custom, through two nested read-only attributes, `built_in` and `custom`. The provider's documentation warns: "More values of `type` may be added, so do not treat every role that is not `built_in` as `custom`."

Aiko asks for a change. The code should check explicitly for `custom` before labelling a role custom, and it should have a separate path for a role that is neither `built_in` nor `custom`, in case new values appear.